No more than 20 items come back on a page when a list operation on Claude API memory stores (beta) includes the text of each item. An application that wants the content of many memories has to work through pages of that size or smaller. The cap on `limit` comes from the query parameter setting `view=full`, the option that fills in `content` where the `basic` view returns `null`.